**User took 40 minutes on our onboarding, now what?**

*We have a few sign-up screens after people choose Continue with Claude while adding our connector. One tester wandered off for lunch and came back 40 minutes later. Can I still finish the redirect to Claude?*

No. Claude's authorization request lasts 30 minutes in this beta sign-up flow, and Claude refuses a redirect that comes later. If more than 30 minutes have passed since you saved the request, skip the redirect and ask the person to start the connection again from Claude. To make that check, store the current time in the browser session along with Claude's request when it first arrives. Short sign-up steps help new users finish inside the limit.